A headline still showing a template's default lorem text is the kind of fault caught when every generated design is inspected. In that case only the faulty design is regenerated, not the whole calendar row. The row's three candidates are created in parallel in Canva and exported as permanent PNGs, and the owner chooses among three sound ones shown together in one carousel. This procedure comes from `okonkwo-campaign.md`, the worked example of the social-content-engine skill in Anthropic's small-business plugin.